**Once Claude hands over the marketing report, it's supposed to offer some next steps, correct?**

Correct. The performance-report skill in Anthropic's Marketing plugin tells Claude to close by asking "Would you like me to:" and listing four options:

- "Create a slide-ready summary of these results?"
- "Draft a stakeholder email with the key takeaways?"
- "Dive deeper into any specific metric or channel?"
- "Set up a reporting template you can reuse next period?"

Two of these repackage the findings for other people, as slides or as an email. One extends the analysis, and one prepares a template for the next reporting period.